**Response of List Users (Claude API)**

List Users, the Claude API endpoint `GET /v1/organizations/users`, returns an object with four fields. `data` is an array of `OrganizationUser` objects, one for each member on the page. `first_id` and `last_id` are each a string or null, and `has_more` is a boolean. A 200 response looks like this:

```json
{
  "data": [
    {
      "id": "user_01WxYzAbCdEfGhJkMnPqRsTu",
      "added_at": "2024-10-30T23:58:27.427722Z",
      "email": "user@example.com",
      "name": "Jane Doe",
      "role": "admin",
      "type": "user"
    }
  ],
  "first_id": "first_id",
  "has_more": true,
  "last_id": "last_id"
}
```